Hannah published a skill for formatting lab reports on the Claude directory some time ago. After hearing about a new way of submitting work, she set aside a weekend in case she had to redo or resubmit her listing. She doesn't need to. When Anthropic announced the directory submission portal on September 25, 2026, it stated: "If you have an existing skill, connector, or plugin on the Claude directory, you do not need to make any changes." All three kinds of existing listing are covered. Anthropic called plugins, which package MCP connectors, Agent Skills, or both, the main way for third-party developers to extend Claude, but it also said that skills and MCP connectors stay as building blocks and that the directory would continue to list them.